Unreliably spelled domain entries in Claude Code's sandbox network settings come with a ready correction. The report `Sandbox network domain entries have unreliable spellings` concerns the hosts you list for sandboxed commands, for instance in `sandbox.network.allowedDomains`. Apply the fix that is printed with it. Both the report and the fix come from the `claude doctor` command.